A successful call to Delete Environment, a beta endpoint of the Claude API, returns HTTP status 200 with a JSON body. The body gives the deleted environment's identifier under `environment_id`, repeats it under the deprecated `id`, and sets `type` to `"environment_deleted"`.

```json
{
  "id": "env_011CZkZ9X2dpNyB7HsEFoRfW",
  "environment_id": "env_011CZkZ9X2dpNyB7HsEFoRfW",
  "type": "environment_deleted"
}
```